At a language school, the registrar handles enrollments in which each task depends on the previous one, and doing them out of order leaves a mess to undo. He wants Claude to follow the order every time.

Pattern 1 in Anthropic's "The Complete Guide to Building Skills for Claude," sequential workflow orchestration, fits this. The guide says to use it when users need multi-step processes in a specific order. A skill here means instructions for Claude in a SKILL.md file.

Anthropic lists four key techniques: explicit step ordering, dependencies between steps, validation at each stage, and rollback instructions for failures. In practice the registrar numbers his steps, notes where a later step uses a value from an earlier one, says what to check before moving on, and writes down what to reverse if a step fails.